**How should I construct the client in a small webhook service?**

*First time doing this. I have a signing secret for my Claude Managed Agents webhooks and an empty Rust project. How do the secret and the SDK client get connected?*

They meet through the environment. Set `ANTHROPIC_WEBHOOK_SIGNING_KEY` to the signing secret in the environment of the process that receives deliveries, then build your client with `Client::from_env()`. That constructor reads the secret from the variable, so the verification call takes only the delivery itself:

```rust
// `client` was built with Client::from_env()
let event = client.beta().webhooks().verify(&body, &headers)?;
```

This beta method checks the delivery's signature and timestamp and returns the parsed event. Give it the raw request body as `body`.